Someone about to start the Claude Academy course AI Fluency for Builders should know that it touches the foundational AI Fluency concepts only briefly, because it is an adaptation of an earlier course for the builder context. To understand those concepts in more depth, a participant should finish the earlier course first. Its title is AI Fluency: Framework & Foundations.